**Q: My script reads `resource.connector_id` on every Claude role permission and crashes on some of them. Shouldn't all resources have the same fields?**

They don't. In the Claude API's List RBAC Role Permissions response (`GET /v1/organizations/rbac_roles/{rbac_role_id}/permissions`, for Claude Enterprise organizations only), `resource` is a tagged union: its `type` names the kind of resource and determines which identifier fields are present.

| `resource.type` | Identifier fields |
|---|---|
| `organization` | `organization_id` (a UUID) |
| `connector_tool` | `connector_id`, `tool_name` |
| `connector_scope` | `connector_id`, `scope` |
| `connector` | `connector_id` |
| `all_connectors` | none |

Your script fails on `organization` and `all_connectors` rows because neither carries a `connector_id`. Branch on `resource.type` first, then read only the fields that belong to that kind.